Writing onboarding notes for new hires, an operations engineer named Leila needs to explain how the Anthropic Computer Use Demo (`computer-use-demo` in anthropics/claude-quickstarts) is started for development, including the key, saved settings and ports.

```bash
export ANTHROPIC_API_KEY=%your_api_key%
docker run \
    -e ANTHROPIC_API_KEY=$ANTHROPIC_API_KEY \
    -v $(pwd)/computer_use_demo:/home/computeruse/computer_use_demo/ \
    -v $HOME/.anthropic:/home/computeruse/.anthropic \
    -p 5900:5900 \
    -p 8501:8501 \
    -p 6080:6080 \
    -p 8080:8080 \
    -it computer-use-demo:local
```

The `export` line sets the API key, and `-e` passes it into the container. Mounting `$HOME/.anthropic` keeps settings such as the API key and custom system prompt between container runs, because the container stores them in `~/.anthropic/`.

Four ports are published: 5900 for direct connections from VNC (remote desktop) clients, 8501 for the Streamlit interface only, 6080 for the desktop view only, and 8080 for the combined agent chat and desktop view. The last line runs the image with `-it`.